**Q: My understanding is that Anthropic's Operations plugin only works with the servers already set up in its `.mcp.json`. Correct?**

No. The `.mcp.json` file pre-configures specific MCP servers, the connectors that link the plugin to outside tools, but any MCP server in the same category works. CONNECTORS.md for the Operations plugin, in Anthropic's knowledge-work-plugins repository, calls plugins "tool-agnostic": they describe workflows in terms of categories such as ITSM (service management), project tracker and knowledge base rather than specific products. For example, the included project tracker servers are Asana and Atlassian (Jira), yet Linear is listed as another option for that category, and an MCP server for it can fill the same role.